A request that a safety classifier declines still gets its own result when it was submitted to Claude as part of a group for asynchronous processing. If 300 Messages API requests go in and four are refused, 300 results come out, and four of them show the type `succeeded` with the stop reason `refusal`. This one-result-per-request behavior belongs to batch processing on the Claude API, also known as Message Batches.